`model:`, `max_tokens:` and `messages:` are the three arguments of a basic `client.messages.create` call in the Anthropic Ruby SDK. Here `model:` is given as a Symbol, `:"claude-opus-5-6"` for Claude Opus 5.6, `max_tokens:` is `16000`, and `messages:` is an array of hashes, each with a `role` and `content`.

```ruby
message = client.messages.create(
  model: :"claude-opus-5-6",
  max_tokens: 16000,
  messages: [
    { role: "user", content: "What is the capital of France?" }
  ]
)
```